`skillListingBudgetFraction`, `skillListingMaxDescChars` and `skillOverrides` are three Claude Code settings for skills. `skillListingBudgetFraction` reserves more or less context for the skill listing. `skillListingMaxDescChars` caps the length of each skill's description in that listing. `skillOverrides` hides or collapses a skill without requiring an edit to its SKILL.md file. All three can go in any settings file: user, project, local or managed.